**Re-validate** is the button on the **Source** step of the plugin submission form in the Claude plugin directory's developer portal that gives you a new validation report after a fix. It is needed because a report covers only the commit that validation read and doesn't change when you push. Push the fix, select **Re-validate** in the same form, and continue through the form to submit once the new report has no findings with the **Blocks** result.